A craft brewery tracks fermentation with an agent on Claude Mythos 5.1. After some tank readings it needs to tell the model which batch matters now, and its requests do not use beta `mid-conversation-system-clear-at-2026-08-21`, which provides system messages that clear after one turn.

The Claude API fallback needs no beta. The app appends the reminder as a `text` block after the `tool_result` blocks, inside the same user message. When the batch changes, a new reminder goes into the newest tool-result message.

Older reminders stay exactly as sent, and Claude Mythos 5.1 acts on the newest one. Removing or rewording them would be an edit under preserved thinking, which ties each `thinking` block to all earlier messages, and the reasoning after the edit would be lost or the request would fail. If the brewery moves to Sonnet 5.5, this form of reminder should not follow every tool result either.